vcpkg, a package manager for C++, is the required tool listed in the Meeting SDK Windows reference of the partner-built Zoom plugin for Claude. The reference installs it from PowerShell in four steps: clone Microsoft's repository into `C:\vcpkg`, change into that folder, run the bootstrap script, and run the integration command.

```powershell
git clone https://github.com/Microsoft/vcpkg.git C:\vcpkg
cd C:\vcpkg
.\bootstrap-vcpkg.bat
.\vcpkg integrate install
```